**The Supply Chain command-center page**

The Supply Chain command-center page is an output of the supplier-quote-request skill in Claude for Manufacturing. It holds the sourcing signal and the RFQ (request for quote) package, and it is produced as an artifact that the user places, with nothing written to any system. The page closes Chain 5. That chain's Quality-side page belongs to the `root-cause-capa` skill, so a single run gives two pages meant for separate audiences.